At a small architecture studio, the managing partner wants two kinds of update: one at the start of the week to plan ahead, and one at the end to see how things went.

Anthropic's small-business plugin handles both through its business-pulse skill, which compiles a one-page snapshot (the pulse) from connected tools. The skill is schedulable, and the chosen preset decides the shape of the output:

| Preset | When | Shape |
|---|---|---|
| Monday | Start of week | Full pulse, forward-looking. What's coming and what needs attention |
| Friday | End of week | Recap. What moved, what closed, what slipped |

The Monday preset fits the partner's planning, since it gives the full pulse and looks forward. The Friday preset fits the review, since it recaps movement, closings and slippage.